**Inventory script for registered keys**

*Want to enumerate our registered keys on Claude Platform on AWS, fetch each one, maybe edit a few. Actions and routes?*

Three IAM actions cover those steps for customer-managed encryption key (CMEK) registrations, the record of which AWS KMS key ARNs your organization has registered:

```text
ListKeys   GET  /v1/organizations/external_keys
GetKey     GET  /v1/organizations/external_keys/{id}
UpdateKey  POST /v1/organizations/external_keys/{id}
```

For `{id}`, pass the KMS key ARN in URL-encoded form. If the script only reads, leave `UpdateKey` out. All three actions are account-scoped and require `Resource: "*"`. An update affects the registration only and does not change the key in AWS KMS.